**Can one collector total up token spend for Office agents and our other Anthropic products?**

Yes. In traces sent to a custom OpenTelemetry collector (Claude Enterprise or direct-provider deployments), Office agents emit an `office_agent.token.usage` span event on each `agent.stream` span, the span for one API call to Claude. The event fires once per token type with a non-zero count and has three attributes:

- `token_usage.type`: `input`, `output`, `cacheRead` or `cacheCreation`
- `token_usage.model`
- `token_usage.token_count`

This mirrors the `*.token.usage` counter shape that other Anthropic products emit, so a single collector can aggregate token cost across products by grouping on `service.name`, which is `office-agent` here. For Office agents, read the figures from span events, because metrics aren't sent to custom collectors.